A publisher runs a nightly job that sends each Claude project's imprint label again, whether or not it changed. This week an organization owner retired one imprint's name in claude.ai. The developer fears that existing projects lost the label, or that tonight's run will fail on them.

The labels are project tags, managed through the Claude Admin API (beta, header `ce-project-tags-2026-10-09`), and retiring one is called archiving. Archiving a tag key or a value changes no project. Projects keep the tags that they have, and the API still returns them, for example from `GET /projects/{claude_project_id}/tags` under `https://api.anthropic.com/v1/organizations/apps`.

Resending is safe too. When a project already has a value, sending that value again changes nothing and always succeeds, even if the value or its tag key is archived. The nightly job needs no special case for projects that already carry the retired imprint.